**Renaming the sandbox to match house style**

A mortgage comparison site wants exact amortization figures, so its developer decides to let Claude run calculations. The team names all its tools in a house style, and he drafts an entry called `calculator` with fields for language and timeout.

Claude's code execution tool, which runs Bash commands and file operations in a sandboxed container, takes no such settings. Its definition has just two fields, both fixed. `type` picks the tool version, and `name` has to be `code_execution`. In the Python SDK:

```python
response = client.messages.create(
    model="claude-opus-5-6",
    max_tokens=4096,
    messages=[{
        "role": "user",
        "content": "Run code to amortize a 30-year loan of 400000 at 6% interest",
    }],
    tools=[{"type": "code_execution_20250825", "name": "code_execution"}],
)
```

Moving to `code_execution_20260120` or `code_execution_20260521` changes only `type`. Every supported model accepts all three versions, though on Claude Haiku 4.5 the newer two behave like `code_execution_20250825`.